# Questions about shipping a Claude Code mod for `claude -p` runs

**My mod submits a follow-up prompt after every turn. Is that safe in `claude -p`?**
Only with a limit. Every prompt the mod submits starts another turn, so a run with neither `--max-turns` nor `--max-budget-usd` continues until someone stops it. With `claude -p "find the TODOs" --max-turns 5`, the mod's next prompt at the limit is refused and the run ends.

**What if I don't control the command line?**
When other people start the run, build the ending into the mod: stop calling `$.prompt.submit` once the work is done.

**Which Claude Code version enforces the limit on a mod?**
Refusing a mod's prompts at the limit begins with v2.1.299. Counting the turns of subagents the mod spawns toward `--max-turns` begins with v2.1.304. If a run overshoots its limit, check `claude --version` in your shell and update anything earlier than v2.1.304.

**A call came back with `the host has ended its input`. Should the mod retry?**
No. The `claude -p` run or Agent SDK session is ending and accepts no further input, so another attempt gets the same reason. This happens, for example, when the SDK application ends its streaming input, or when stdin closes on a run started with `--input-format stream-json`. Have the mod stop making that call.

**Can I prevent that refusal?**
If you start the run yourself, you can. Next time, keep the streaming input or stdin open until the mod has no more calls to make.